Before moving a crop-planning assistant to a cloud provider, its developer checks one thing. On the Claude API, the assistant uses Claude Mythos Preview, which answers frost-date questions quickly and works longer on rotation plans. She wants that to continue on Google Cloud or Microsoft Foundry.

The behavior is adaptive thinking, in which Claude decides per request whether to think and how much. Claude Mythos Preview is listed for it on the Claude API. It is not listed on Claude Models on Google Cloud (Google managed), Microsoft Foundry (hosted on Anthropic), or Microsoft Foundry (hosted on Azure).

The move therefore involves picking another model. Claude Mythos 5.2, 5.1, and 5 support adaptive thinking through the Messages API on the first two platforms, while the Azure-hosted list has no Mythos model. Set `thinking` to `{"type": "adaptive"}` and compare results on the same requests.